international-expansion is a skill in the employment-legal plugin of Claude for Legal, Anthropic's repository of reference agents, skills and data connectors for legal work. Two commands rely on it. `/employment-legal:expansion-kickoff` starts expansion planning for a new country. `/employment-legal:expansion-update` updates the status of an expansion project that is in progress. What either command produces is a draft for attorney review.